# How to list Message Batches across pages with the Anthropic TypeScript SDK

List methods in the Claude API are paginated, meaning that results arrive one page at a time. The Anthropic TypeScript SDK offers an automatic way and a manual way to move through them, shown here with `client.messages.batches.list()`.

## Collect everything

Iterate over the list call with `for await ... of`. The SDK requests further pages whenever the loop needs more items, so the loop covers all pages.

```typescript
const client = new Anthropic();

const allMessageBatches = [];
for await (const messageBatch of client.messages.batches.list({ limit: 20 })) {
  allMessageBatches.push(messageBatch);
}
```

## Take one page at a time

Awaiting the list call gives a single page. Its items are in `page.data`, `hasNextPage()` reports whether another page exists, and `getNextPage()` fetches it.

```typescript
let page = await client.messages.batches.list({ limit: 20 });
for (const messageBatch of page.data) {
  console.log(messageBatch);
}

while (page.hasNextPage()) {
  page = await page.getNextPage();
  for (const messageBatch of page.data) {
    console.log(messageBatch);
  }
}
```

## Watch the page requests

To see the HTTP traffic behind either loop, raise the log level to `'debug'`. Set the `ANTHROPIC_LOG` environment variable or pass the `logLevel` client option; when both are present, the client option wins.

```typescript
const client = new Anthropic({ logLevel: "debug" });
```

At that level the SDK logs requests and responses with their headers and most bodies. Some bodies are left out: file uploads and downloads, streamed responses (apart from an event the SDK can't parse), and error responses that the SDK retries. A page request that fails and gets retried therefore won't show its error body. These logs are for debugging only, and their format and content may change from one release to the next.